Tables that reports or dashboards consume make the entry point for understanding a data environment one has not seen before. Once those "output" tables are identified, the next move is upstream, toward the tables that supply them. Working backward from consumption in this order is the instruction that Claude receives for exploring lineage in `/explore-data`, a skill of the Data Analyst plugin in Anthropic's knowledge-work-plugins repository.